**Reference sheet: tools and data coverage of the Open Targets connector**

*What it is.* The Open Targets connector is an MCP for Claude, found at claude.com/marketplace/plugins/open-targets-connector with an "Add to Claude" link. Its marketplace tagline presents Open Targets as a platform for drug target discovery and prioritisation. The connector supplies both an interface built for the purpose and instructions, so that the data and analyses of the Open Targets Platform can be accessed and interpreted.

*Tools.* Four tools come with the connector, listed in this order:

1. `get_open_targets_graphql_schema`
2. `search_entities`
3. `query_open_targets_graphql`
4. `batch_query_open_targets_graphql`

Three of the four names contain `open_targets_graphql`, and `search_entities` is the exception. The last two names differ only in the prefix `batch_`.

*Annotation coverage.* The marketplace listing says that the Open Targets Platform integrates relevant annotation information about the following subjects:

- targets
- diseases/phenotypes
- drugs
- variants
- GWAS and molecular QTL studies
- credible sets

Besides the annotation on each of these subjects, the listing states that the Platform integrates their most relevant relationships. The two lists on this sheet describe different layers: the four tools belong to the connector, while the six annotation subjects belong to the Open Targets Platform behind it.